A solar-panel installer's proposal writer runs on the Claude API, and its cost review produced a numbered list: model change first, prompt caching second, batch processing third. A developer reads it as a to-do list and opens a branch to swap the model.

The numbering ranks levers by savings ceiling, the most each could save, with the profile evidence shown behind every figure. It should be labeled that way, because the order of application is separate and fixed. Free wins come first, starting with prompt caching, which stays on permanently; they also include input, loop and output hygiene and batch processing, and they cut cost without lowering quality. Tradeoffs such as budgets, effort, model choice and multi-model architectures come last, since each changes what the model can do. The model swap therefore waits, and it needs its measured quality cost presented and explicit acceptance.